A veteran researcher has spent twenty years building searches out of keywords, quotation marks and connectors like AND, OR and NOT. Sitting down to try legal research in Claude, she reaches for the same habit.

With the CoCounsel Legal plugin for Claude, that habit should be set aside. The plugin, which brings Westlaw Deep Research to CoCounsel Legal subscribers, is not meant for Boolean search queries, meaning searches assembled from terms and logical operators. The reason is that the tool expects natural language.

She should write the question as an ordinary sentence that names the issue and the jurisdiction. One of the plugin's own examples shows the form: "Research how California courts have treated non-compete agreements for executive employees since 2020." A request like that produces a fully cited report with links to Westlaw and Practical Law sources.